OpenTelemetry export is an optional feature of Claude Desktop on third-party (3P), and its destination is a URL that the organization configures, not a fixed Anthropic host. That URL may use a port other than 443, and it may use plain `http://`, so the firewall rule has to match what was entered. Once export is configured, the corporate perimeter firewall needs to let devices reach the host named in `otlpEndpoint`.